**Q: Verifier, challenge, state: how does the Zoom plugin's OAuth example generate them?**

The Express backend in the In-Client OAuth example of the partner-built Zoom plugin (Anthropic's knowledge-work-plugins repository) creates all three with Node's `crypto` module, inside its `/api/auth/challenge` route:

```javascript
const verifier = crypto.randomBytes(32).toString('hex');
const challenge = crypto.createHash('sha256')
  .update(verifier)
  .digest('base64url');
const state = crypto.randomBytes(16).toString('hex');
```

The PKCE verifier is 32 random bytes encoded as hex. The challenge is derived from it: a SHA-256 hash of the verifier, output as base64url. The state is a separate value of 16 random bytes in hex, which the backend later checks for CSRF protection before it exchanges the authorization code.